If Claude Code exits without starting anything and prints `Couldn't tell whether --bg is a flag or text here`, the argument stood in an ambiguous position, such as after a run of combined short flags. Claude Code treats a whole argument as the background-session flag only in a spot that can hold a flag. That rules out anything following a bare `--` separator and any place where a different flag is waiting for its value. To start the background session, lead the command with `--bg` and follow it with the prompt:

```bash
claude --bg "<prompt>"
```